**Four misconceptions about artifacts in eval hill-climbing reports**

The Claude API workflow `/claude-api hillclimb` improves a Claude app over repeated runs of a fixed eval and builds a report in either a full or a lite version. Several beliefs about that report are wrong.

**"Both versions show my artifacts."** Only the full viewer does, in its Transcripts tab, through ready-made slots that the eval runner fills in. The lite report draws nothing of the kind. It offers a link to each trace file, the stored conversation for a case.

**"A generated page belongs on the results row."** An HTML file that the model produced is an output. The runner stores it under the variant directory and attaches it to the trace turn that created it:

```json
{"role":"assistant","content":"...","attachments":[{"kind":"html","ref":"v2/out/case_3.html"}]}
```

**"A download instead of a preview means something broke."** Two cases lead there by design in the full report. A docx or pptx attached with kind `file` is not rendered and gets a download chip. A file too large for the limit of roughly 2 MB is not inlined into `report.html` and stays a download link, so that the report does not balloon.

**"The viewer's display options are fixed."** They can be extended. When a flow needs something that the prebuilt viewer does not cover, the component to change is `ArtifactView` in `report/frontend/atoms.jsx`, and `frontend/scripts/build.sh` rebuilds the viewer. This option has a limit: the frontend sources are not extracted with the claude-api skill.